**Turn two after a refusal**

On the first turn of a Claude API conversation, the first model declined and a fallback model answered. Running the first model again on the next turn could mean paying for another probable decline. Server-side fallback (beta) avoids that cost if the follow-up request still includes the `fallbacks` field, because the first model is then skipped and its attempt is not billed. No fallback credit applies to a turn served this way. The mechanism that does the skipping is called sticky routing.